**Q: When a merchant asks Shopify's Sidekick an analytics question, what does it actually do? One query and done?**

It can take several steps, in what Anthropic's Shopify case study calls an agentic loop, meaning the assistant keeps pulling in relevant context before it answers. Andrew McNamara, Shopify's Vice-President & Head of Machine Learning, described it this way: "Now they just ask Sidekick and it can combine other aspects of Shopify—look up certain products, write analytics queries, then use that information to write an even better or more contextual analytics query." So the results of earlier lookups and queries can inform a later query. Sidekick, Shopify's AI commerce assistant, used Claude Sonnet 4.5 at the time of the case study.